**Reviewing JupiterOne integration ingestion status from Claude**

A user who wants to review integration ingestion status in JupiterOne can ask Claude in natural language. The related tools are named for definitions (`get-integration-definitions`), instances (`get-integration-instances`), events (`get-integration-events`) and jobs (`get-integration-job` and `get-integration-jobs`). That makes five integration tools, all supplied by the JupiterOne connector found in the Claude marketplace.